**The `active` status of External Storage**

`active` is the status that an External Storage takes once an Admin API request has successfully attached it to a workspace. External Storage is Anthropic's record of the Google Cloud Storage bucket you supply for Enterprise Frontier Safeguards (EFS, in beta). The status reflects a successful attach, but the attach itself doesn't take effect right away. Hold back any traffic that you need stored in the bucket until you have confirmed that objects are arriving there.